Best, likely and worst scenarios in a weighted sales forecast can be produced by Claude from a CSV file of comma-separated values or from a description of the pipeline. A seller without a file to upload can therefore describe the pipeline instead. In the Sales plugin from the Claude marketplace, the command that generates these forecasts is:

```
/forecast
```